**`modelPicker` in Claude Code settings**

`modelPicker` requires Claude Code v2.1.242 or later. Its value is a single ordered list of rows together with a replace flag, and Claude Code never merges rows from two places. Only three levels count for this key: managed settings (those an organization deploys), JSON passed with the `--settings` flag, and user settings in `~/.claude/settings.json`. The highest of these that defines `modelPicker` supplies the whole value. The key is ignored in project and local settings.